The marketing team at a travel company asks whether they can make slide decks and design work in Claude Desktop, and the IT manager wants a separate switch for each. Four Beta keys, added to the configuration reference in Claude Desktop v7.37095.0 (2026-11-24), cover this:

- `artifactsEnabled` (boolean): Allow Artifacts
- `artifactsDesignEnabled` (boolean): Allow Design
- `artifactsSlidesEnabled` (boolean): Allow Slides
- `artifactsDesignSystemPlugins` (array of strings): Design systems

Some of her laptops lag behind on updates, so she checks which versions understand the keys. They were new to the reference in that release, but the app had been reading them earlier. Versions from 4.16336.0 already read the three boolean keys, and versions from 5.11492.0 already read `artifactsDesignSystemPlugins`. A laptop on a version between those two reads the switches for Artifacts, Design and Slides but predates support for the design systems list.